**The clock at the top of the prompt**

Darnell's dispatch assistant for a courier company opens its system prompt with the current time, followed by pages of routing rules. He switched on prompt caching in the Claude API, yet no request ever reuses what an earlier one stored.

The timestamp is the cause. Caching pays off only while the prefix, the repeated start of the prompt, stays identical. A timestamp or request ID at the top changes it on every request, so it never matches what was written to the cache.

The fix is to reorder: static content goes first, an explicit cache breakpoint marks its end, and whatever varies goes after it in the newest user turn. In Python:

```python
system = [{"type": "text", "text": routing_rules, "cache_control": {"type": "ephemeral"}}]
messages = [{"role": "user", "content": f"Time: {now}\n\n{question}"}]
```